**From usable to covered: desktop Cowork sessions**

A Claude Enterprise member may be able to run Cowork on the desktop without Anthropic's Business Associate Agreement (BAA) covering it, which is the situation whenever the HIPAA configuration has not been applied. Applying that configuration to both Claude Code (local mode) and Cowork (local mode), under a BAA version accepted after 12/2/25, changes the status. Cowork in Claude Desktop then becomes an Eligible Service.